A developer adding the quickstart's tunnel to an agent in the Claude Console might stop at the MCP server card, expecting to supply credentials. For the sample server that ships with the MCP tunnels quickstart on Claude Platform (research preview), there are none to supply, since it accepts calls without authentication. The reason is specific to that sample server. The prompts to pass over on its card are labeled **Connect** or **Needs vault**.